An analyst at a regional car wash company, Devon, prepares a monthly summary. His manager asks for three views: how things have moved over time, how individual sites look, and what is happening with particular search terms. Devon wants to know whether Claude can reach reports organized those ways.

The Local Falcon plugin in the Claude marketplace offers a pair of tools for each of three report types: trend, location and keyword.

```
listLocalFalconTrendReports
getLocalFalconTrendReport

listLocalFalconLocationReports
getLocalFalconLocationReport

listLocalFalconKeywordReports
getLocalFalconKeywordReport
```

Each pair is built the same way. One tool name begins with `list` and ends in the plural `Reports`, and its partner begins with `get` and ends in the singular `Report`. Going by the names, the trend, location and keyword pairs correspond to the three views that Devon's manager requested.